An invoicing tool asks the model to total several line items and reply "Number only", and it also has a rounding note to pass along. The safe order is note first, question second, both within the same user message. Delivering the note as a separate system-role entry right behind the question carries a risk: the model can bypass thinking and return the wrong figure. This behavior concerns Claude Sonnet 5.6 in the Claude API and its handling of mid-conversation `role: "system"` messages that follow a result-only calculation question.